**`anchor_activity` and `reflect_prompt`**

`anchor_activity` and `reflect_prompt` are two keys in the `shared` block of `differentiation.json`, the baseline file in Anthropic's k12-lesson-differentiation skill. `anchor_activity` is the early-finisher task. It is written in student-facing second person and contains directions only, with no rationale. `reflect_prompt` is the closing reflective question. The `shared` block that holds them is the file's registry for content entered once.